# Worked example: a Ruby startup probe for the Claude Messages API

Before a job queue starts, a probe sends one small Messages API request through the Anthropic Ruby SDK and reports why it failed. The block passed to `probe` makes the request.

```ruby
def probe
  yield
  :ok
rescue Anthropic::Errors::AuthenticationError
  :unauthenticated # 401
rescue Anthropic::Errors::PermissionDeniedError
  :no_permission # 403
rescue Anthropic::EnforcedSpendLimitReachedError
  :spend_cap
rescue Anthropic::Errors::RateLimitError
  :rate_limited # other 429
rescue Anthropic::Errors::APITimeoutError
  :timed_out
rescue Anthropic::Errors::APIConnectionError
  :network
end
```

The spend-cap clause sits above `RateLimitError` because the 429 class also catches it. That clause depends on an error code, which the Messages API adds to a spend-cap 429 and Claude Managed Agents doesn't. A Ruby error exposes `error_code` and `type` as symbols.

Other SDKs change the probe in these places:

- **Access.** Java catches `UnauthorizedException` for 401 and PHP catches `AuthenticationException`. Both use `PermissionDeniedException` for 403.
- **429.** Java and PHP put `EnforcedSpendLimitReachedException` ahead of `RateLimitException`. Go tests `apierr.StatusCode == http.StatusTooManyRequests` on a `*anthropic.Error`, and Rust matches `CallError::Api(error) if error.kind() == ApiErrorKind::RateLimit`.
- **Error codes as values.** Go compares `apierr.ErrorCode()` with `anthropic.ErrorCodeEnforcedSpendLimitReached`. Rust compares `error.error_code()` with `Some(&ErrorCode::EnforcedSpendLimitReached)`. Java's `errorCode()` and `type()` return an `Optional` each.
- **Client timeout.** This is the case where the SDK stopped waiting. Rust separates it as `CallError::Timeout(error)`, or `StreamError::Timeout(error)` in mid-stream. It merges with connection failures in Java's `AnthropicIoException`, in PHP's `APIConnectionException`, and in Go's non-`nil` errors that aren't a `*anthropic.Error`.